Sasha owns a search service that launches soon with no alerts configured. She hopes the team's new AI on-call helper can simply keep watch and notice when something breaks.

Anthropic's oncall-kit does not work that way. Its `oncall-setup` skill states that there is no detection routine to install in Phase 4 (Install), because detection stays in the team's deterministic alerting. The routines it does generate are handoff, an optional morning sitrep, alert investigation and an opt-in weather report. In the kit's loop, an alert fires first, and Claude then investigates and posts a diagnosis. For a service launching without alerts, like Sasha's, the skill tells Claude to propose starter rules per `templates/routines.md` instead. Under the kit's default install mode for alert rules, Claude drafts and a human installs.